A help-desk technician at a hotel group is chasing an intermittent problem in the Claude Desktop application itself. The company's collector shows only the app's errors, and he wants its lower-level events as well.

The setting is `otlpDesktopLogLevel` in Claude Desktop on 3P (third-party deployments), labeled "Desktop telemetry export level" and available since version 1.9255.0. It sets the lowest level of the application's own events to export, separate from tasks and Code sessions. The choices are `off`, `error`, `warn`, `info` and `debug`, and `error` is the default when the key is unset, which explains what he sees.

```json
{
  "otlpDesktopLogLevel": "debug"
}
```

After the investigation he can go back to `error`. Choosing `off` has a side effect beyond stopping those events: users also cannot rate Claude's responses at that level.